Franz-Josef Schrepf, Head of Enterprise Revenue and Partnerships at OpusClip, summed up his team's plan for proactive agents in Anthropic's Claude Code case study of the company. "We've already validated the workflows," he said. "Now we want them running continuously." His B2B revenue team had built its on-demand workflows with Claude Code and was building toward agents for campaign reply triage, pre-call research, and account-health monitoring.